**Q: My understanding is that `slack_grid_channel` gives you Slack's own IDs rather than an `slch_` identifier. Do I have that right?**

A: You do. In the `anthropic_beta_claude_tag_slack_channels` data source of the Anthropic Terraform provider, `slack_grid_channel` is one of the six settings levels listed under `items.sources.enabled`, which says where the setting for whether Claude is on comes from. It holds a read-only `slack` block with Slack's own identifiers for the channel under another workspace. Inside that block, `channel_id` starts with `C` or `G`, such as `C0456EFGH`, and `workspace_id` starts with `T`, such as `T0123ABCD`. The `slack_channel` and `slack_parent_channel` levels instead carry an identifier starting with `slch_`.